**Code review: deployment paths for Claude Code managed settings**

A pull request proposes these targets for rolling out the organization's Claude Code policy:

```text
Windows file:      C:\ProgramData\ClaudeCode\managed-settings.json
Windows registry:  HKLM\SOFTWARE\Policies\ClaudeCode, value "Policy"
Linux:             ln -s /opt/policy/claude.json /etc/claude-code/managed-settings.json
```

**Windows file: blocking.** That is the legacy location, and Claude Code ignores it. The Windows system directory is `C:\Program Files\ClaudeCode\`. Place `managed-settings.json` there, along with `managed-mcp.json` and the optional `managed-settings.d/` directory if we use them. If Macs join the rollout later, their equivalent is `/Library/Application Support/ClaudeCode/`.

**Windows registry: blocking.** The key is right, but the value has to be named `Settings`. Store the policy JSON in it with type `REG_SZ` or `REG_EXPAND_SZ`. On machines where we can't write the machine-level `HKLM` key, the HKCU mechanism takes an identical `Settings` value under `HKCU\SOFTWARE\Policies\ClaudeCode`.

**Linux link: not blocking.** `/etc/claude-code/` is the correct directory for Linux and WSL, and any of the file-based policy files may be a symbolic link. Claude Code follows the link and reads its target, so this policy will be enforced. The target, `/opt/policy/claude.json`, is outside the system directory, though, so `/status` and `claude doctor` will show a warning that names the file. The same warning appears whenever Claude Code can't confirm that a link stays inside the directory. To remove it, point the link at a target inside `/etc/claude-code/`.